Invented precedent multiples are ruled out by S&P Global's tear-sheet skill: if the tools return nothing on similar deals, the Investment Banking / M&A tear sheet prints "Comparable transaction data not available from data source." To find such deals, the skill searches a narrow industry term, preferring "cloud infrastructure software M&A" to "technology M&A", along with any comps the user supplied. Results are laid out by Date, Target, Acquirer, EV ($M), EV/Rev and EV/EBITDA. The `ib-ma.md` reference in anthropics/financial-services calls this data-permitting table Comparable Sector Transactions.